A trucking company has just bought new vehicles, and its accountant needs the year-end value of its equipment after wear is charged. The D&A (depreciation and amortization) schedule in the formula reference of the 3-statement-model skill, in the model-builder agent plugin of Anthropic's anthropics/financial-services repository, keeps two running balances and nets them:

```
Beginning PP&E (Gross)
+ CapEx
= Ending PP&E (Gross)

Beginning Accumulated Depreciation
+ Depreciation Expense
= Ending Accumulated Depreciation

PP&E (Net) = Gross PP&E - Accumulated Depreciation
```

Gross property, plant and equipment (PP&E) rolls forward by adding capital expenditure (CapEx) to the beginning balance. Accumulated depreciation rolls forward by adding the period's depreciation expense. Net PP&E is the gross figure less accumulated depreciation. Starting from gross PP&E of 900 with CapEx of 200, and accumulated depreciation of 300 with expense of 100, the accountant ends with 1,100 gross, 400 accumulated and 700 net.